ZoomVideoSDK.Win32, the Win32 sample for the Zoom Video SDK on Windows, cleans up in four ordered steps: leave, removeListener, cleanup, destroy. The production review in the Zoom plugin's UI Integration Guide for Zoom Video SDK Windows, kept in Anthropic's knowledge-work-plugins repository, marked this cleanup sequence as passing and recorded it this way:

```
leave → removeListener → cleanup → destroy
```